Open-web material on social problems and innovation passes through a quality check before Brian Impact Foundation's assessment criteria are applied to it. Claude receives the raw data, pulls out details on potential fellowship candidates, summarizes the contents, and analyzes the data's type, structure and quality. Only information meeting a certain quality threshold is then arranged by Claude according to the foundation's criteria for applicants. The platform that collects the data and sends it to Claude is the Benevolence Enhancing Expert System, or BEES.